Each time Devendra, the founder of a language-learning app, opens a new chat, he has to explain his product again: what the team is building, what users complain about and which goals matter this year. He wants an assistant that already has that background.

Craft.io, a product management platform in the Claude marketplace, addresses this problem. According to its listing, Craft.io gives Claude persistent, structured context about a product, made up of work items, customer feedback and strategic OKRs (objectives and key results). The stated purpose is that Claude can reason about the product "from high-level strategy down to granular execution, across every conversation." For Devendra, the three kinds of background he keeps retyping match the three kinds of context the listing names. He would keep that information in Craft.io and use the "Add to Claude" link at claude.com/marketplace/plugins/craft-io.